**`Message` from `anthropic.types` in message helpers (Python SDK)**

`Message`, imported from `anthropic.types` in the Anthropic Python SDK, is the type of a complete message object. Helpers can test for it with `isinstance` and use its `content`, while passing strings and block lists through unchanged.

```python
from anthropic.types import Message

def add_user_message(messages, message):
    user_message = {
        "role": "user",
        "content": message.content if isinstance(message, Message) else message
    }
    messages.append(user_message)

def add_assistant_message(messages, message):
    assistant_message = {
        "role": "assistant",
        "content": message.content if isinstance(message, Message) else message
    }
    messages.append(assistant_message)
```

Both functions then accept a string, a list of blocks, or a full `Message`, and they differ only in the role they assign.